`DefaultConfig` on `BetaManagedAgentsAgentToolset20260401Params` is where the C# SDK sets the default permission policy of the agent toolset in Claude Managed Agents (beta). Assigning a `BetaManagedAgentsAutoPolicy` to its `PermissionPolicy` selects the policy called `auto`. With `auto`, a tool call can pause until it is approved, and the application's loop over the session's event stream supplies the answer.

```csharp
using Anthropic.Models.Beta.Agents;

var toolset = new BetaManagedAgentsAgentToolset20260401Params
{
    DefaultConfig = new() { PermissionPolicy = new BetaManagedAgentsAutoPolicy() },
};
```